**Q: I'm new to the datapack-builder skill and nervous about wrong numbers reaching a committee. How is Claude supposed to check accuracy before handing over the workbook?**

Step 5.1 of the datapack-builder skill, in the investment-banking plugin of Anthropic's financial-services repository, gives Claude five things to validate. Every number must trace to a source, which Claude checks by spot-checking samples and citing documents, URLs or servers. All calculations must be formula-based, with no hardcoded values. Subtotals and totals must be mathematically correct. Years must display without commas, so 2024 and not 2,024. Finally, the workbook must contain no formula errors of the types #REF!, #VALUE!, #DIV/0! or #N/A.